`--listen-fd`, `--decider-fd`, `--decider-in` and `--decider-out` are flags of `srt-proxy`, the standalone HTTP proxy in Anthropic's Sandbox Runtime (srt). Each takes an inherited file descriptor that the host opened before starting the proxy. `--listen-fd <fd>` is a listening socket the host bound, either a unix socket in a directory only the host can reach or a TCP socket. `--decider-fd <fd>` is a bidirectional socket to the decider, the process that allows or denies requests. `--decider-in <fd>` (decider-to-proxy) and `--decider-out <fd>` (proxy-to-decider) provide that connection as two pipes.

```sh
srt-proxy --lifeline-fd 3 --listen-fd 4 --decider-fd 5 --ca-fd 6
```